An insurance adjuster's workbench bundles damage photos with years of typed claim correspondence and asks for a written summary. The developer's sizing note, copied from an older project, treats a million tokens as 750,000 words.

Claude Opus 4.8 suits the input mix, since it accepts text and images and returns text, with a 1M-token context window. The sizing note needs correcting, though. A tokenizer is what splits text into tokens, and the current one was introduced with Claude Opus 4.7. On it, 1M tokens holds roughly 555k words, or about 2.5M Unicode characters. The figure of about 750k words per 1M tokens applies to models that came before it.

A 650,000-word correspondence file therefore looks safe under the old rule but exceeds the rough capacity for Claude Opus 4.8. The workbench should split or trim such files.